An HTTP 402 response from the Claude API indicates trouble with billing or payment, and the error type it carries is `"billing_error"`. The next code up, HTTP 403, says that the credential isn't allowed to do what was requested; its error type is `"permission_error"`. Both are classed as non-retryable, and code that classifies errors by type name matches on these two strings.